**Q: Presumably a `TRACE` request goes to my decider like any other, and I can allow it through `srt-proxy`?**

No. `srt-proxy`, from Anthropic's Sandbox Runtime, refuses `TRACE` and `TRACK` itself with `405` and deny code `method_refused`, without asking the decider, the process that otherwise rules on requests. This holds on plain HTTP and inside a terminated tunnel. The response to these methods echoes the request, which would return a decider-supplied credential to the client.

In practice the `405` is what `TRACE` gets. The HTTP parser of Node and of Bun 1.4 rejects `TRACK` as an unknown method and answers `400` with no deny code before any proxy code runs, and under Bun 1.3 the connection is closed without an answer. `TRACK` would get the `405` on a runtime whose parser let it through.